Quick initial feedback is what users expect from real-time systems, chatbots, and interactive applications. When the language model behind such a product, Claude for example, begins its reply sooner, the experience is more seamless and engaging. The responsiveness indicator that captures this is time to first token (TTFT), the time from receiving a prompt to generating the first token of output, and a lower value means an earlier start.